**My error handler treats 429 as "out of budget" on Claude Platform on AWS. Will that catch the spend limit our admin set in the Claude Console?**

No, the status code differs. Reaching a limit that your organization set for itself, at either the organization or the workspace level, makes requests fail with HTTP 400. HTTP 429 is the response when you reach the monthly spend cap that comes with your usage tier.

The 400 failures continue until 00:00 UTC on the first day of the next month. You can end them earlier by raising or removing the limit. Have your handler recognize the 400 spend limit error as well as the 429 spend-cap error.